A session resource is how Claude Managed Agents gives a session access to code on GitHub: the repository is mounted when the session is created. In the Anthropic Go SDK, where Managed Agents calls live under `client.Beta`, resources are listed in the `Resources` field of `anthropic.BetaSessionNewParams`. The field's type is `[]anthropic.BetaSessionNewParamsResourceUnion`, and an entry for a repository sets the `OfGitHubRepository` variant.

```go
Resources: []anthropic.BetaSessionNewParamsResourceUnion{
    {
        OfGitHubRepository: &anthropic.BetaManagedAgentsGitHubRepositoryResourceParams{
            URL:                "https://github.com/org/api",
            MountPath:          anthropic.String("/workspace/api"),
            AuthorizationToken: "ghp_your_github_token",
        },
    },
},
```